**Scope** is the setting that lets someone with the organization user role create a Claude Developer API key. On the Claude Console's API keys page, click **Create key**, and click **Somewhere else** if the dialog first presents other ways to connect. Then point **Scope** at a workspace where you are a Workspace Developer, Workspace Limited Developer, or Workspace Admin. If **Create key** is missing or disabled, or the Console denies permission, ask an organization admin, who can change your role, change the key creation settings, or create a service account key for your workload.